**Q: I thought Claude Code always hid `.claude/settings.local.json` from git, but I made one in my editor and git sees it. What happened?**

The automatic protection depends on Claude Code writing the file. `.claude/settings.local.json` is the project local settings file, which holds your personal overrides for one project. The first time Claude Code writes it in a git repository that doesn't already ignore it, Claude Code adds it to your global git excludes, and that keeps it out of your commits.

Creating the file by hand skips that step. If you made it yourself and Claude Code hasn't written to it yet, you have to add it to `.gitignore` on your own:

```
.claude/settings.local.json
```